The release checklist for a C# construction-estimating app has one box for its Claude upgrade: "packages install cleanly." The developer raised `Anthropic` to 13.0.0 to adopt Claude API version `2026-10-21`, left `Anthropic.Foundry` and `Anthropic.Mcp` alone, and ticked it.

That box proves too little. Companion packages older than 1.0.0 install beside `Anthropic` 13.0.0, yet they can fail when they run. This applies to `Anthropic.Bedrock`, `Anthropic.Vertex`, `Anthropic.Foundry`, `Anthropic.Aws`, `Anthropic.GoogleCloud` and `Anthropic.Mcp`. Version 1.0.0 of each needs `Anthropic` 13.0.0.

A better checklist confirms that every one of those six packages the project uses is at 1.0.0 in the same upgrade, and that the app has been tested against `2026-10-21`. Amazon Bedrock calls to models numbered 4.6 or lower are left on the SDK version they use today.